Effort level `xhigh` was tuned for long-running agentic and coding tasks, meaning those lasting over 30 minutes with token budgets in the millions. Anthropic added it on Claude Opus 4.7 on April 16, 2026 and placed it between two other levels, `high` below it and `max` above it. Using it required no beta header.